**Read the federated token file at import time, or inside the provider?**

*Writing a Python token provider with `requests` so an AKS pod can reach the Claude API through Entra Workload Identity.*

Put the read inside the function. The Anthropic Python SDK calls the provider again on each refresh, so each call then reads the file and asks Microsoft Entra ID for a token:

```python
import os
from pathlib import Path

import requests


def fetch_entra_token_via_federation() -> str:
    federated_token = Path(os.environ["AZURE_FEDERATED_TOKEN_FILE"]).read_text()
    response = requests.post(
        f"https://login.microsoftonline.com/{os.environ['AZURE_TENANT_ID']}/oauth2/v2.0/token",
        data={
            "client_id": os.environ["AZURE_CLIENT_ID"],
            "grant_type": "client_credentials",
            "scope": "api://<APP_ID>/.default",
            "client_assertion_type": "urn:ietf:params:oauth:client-assertion-type:jwt-bearer",
            "client_assertion": federated_token,
        },
        timeout=5,
    )
    response.raise_for_status()
    return response.json()["access_token"]
```

Replace `<APP_ID>` with the client ID of the app registration that represents the Claude API audience. The workload identity webhook injects the three `AZURE_` variables. `raise_for_status()` checks the response before the function returns its `access_token` field.